An aquarium-maintenance app asks Claude for care advice, reads water sensors, and orders supplies from a wholesaler. Its developer, upgrading the `anthropic` Python SDK from 0.x to 1.x, is about to run a project-wide find-and-replace on every matched word. That would damage working code, since many matches only share a name with something the upgrade affects.

Each hit is classified first, and an unrelated use of the same name is left alone. In this app, four kinds of match stay exactly as written:

- `httpx` calls to other services, such as the wholesaler
- `urllib.parse`
- a pydantic `.parse_obj`
- a `temperature` variable that holds the heater's thermostat setting

The edits go to SDK call sites, meaning code that feeds or calls the Anthropic client, and to tests, docs and notebooks inside the upgrade's scope.